Self-hosted sandboxes are among the Claude Managed Agents features offered on Claude Platform on AWS, alongside agents, environments, sessions, scheduled deployments, credential vaults, memory stores, webhooks and multiagent orchestration. They can't be combined with memory stores on this platform: a session on a self-hosted environment that includes a memory store is rejected at creation. Sessions on cloud environments attach memory stores as usual. First-party Claude Managed Agents has no such split and permits memory stores on either environment type.